**A wall display for waiting tasks**

A comic-book lettering studio wants a screen in the office showing the tasks waiting for its agent's machines. The screen should observe the queue and never take anything from it.

With Claude Models on Google Cloud (Anthropic managed), reading an environment's work queue and its statistics requires only the IAM permission `environments.get`. Granting `roles/claude.viewer` on the Google Cloud project gives the display these routes:

```
GET /v1/environments/{environment_id}/work
GET /v1/environments/{environment_id}/work/stats
GET /v1/environments/{environment_id}/work/{work_id}
```

One neighboring route uses the same HTTP method but is out of reach. `GET /v1/environments/{environment_id}/work/poll` is how a self-hosted sandbox worker polls for work, and it requires `environments.processWork`, which only the User and Admin roles hold. If the display calls it under the Viewer role, Google Cloud answers with HTTP 403.